**Separating API resources by use case in the Claude Console**

A team that uses the Claude Console for several different purposes can divide its API resources by use case without leaving its organization. The feature for this is the Workspace, a collaborative space within a Console organization. When planning how finely to split things up, keep the cap in mind, because one organization cannot have more than 100 Workspaces.